# How to Clean Up an Overgrown Claude Code Setup

This procedure is for the team that maintains a repository's Claude Code configuration. It applies once per-directory CLAUDE.md instruction files have stopped scaling, which shows up as stale files, drifting conventions, and a root file that nobody owns.

**Step 1: Relocate content.** Take conventions and reference material out of CLAUDE.md, which is always loaded, and move them to mechanisms that load on demand. The options are skills, plugins, and MCP servers.

**Step 2: Connect an existing index.** An organization that already operates a code search or RAG index over the repository can offer it to Claude Code as an MCP tool. Claude queries the tool in place of reading files directly.

**Step 3: Point teammates to the right plugin.** Commit a map from repository paths to plugins. Then write a script for a `SessionStart` hook that does three things:

- reads the launch directory from the hook input,
- looks that directory up in the map,
- prints the matching recommendation as plain text.

Claude Code adds the hook's plain-text stdout to Claude's context ahead of the first prompt, so Claude can pass the recommendation along in its first reply.

**Step 4: Audit skill usage.** Turn on the OpenTelemetry logs exporter and set `OTEL_LOG_TOOL_DETAILS=1`, which records skill names verbatim instead of redacting them. Every invocation produces a `skill_activated` event. Its `skill.name` attribute identifies the skill, and `invocation_trigger` states whether a command, Claude, or a nested skill invoked it. Use the results to decide which skills to consolidate or retire.